The text editor tool workflow on the Claude API has six steps. First, the application sends the tool with a user prompt. Second, Claude issues a `view` command to examine a file or directory. Third, the application runs it and returns the results. Fourth, Claude may issue an edit such as `str_replace` or `insert`. Fifth, the application makes that edit and returns the results. Sixth, Claude gives a complete explanation of what it found and what it changed.